A platform engineer at a telehealth company has been opening a dozen Claude Code terminal windows by hand to split a large migration into pieces. He would like a script to launch and coordinate all those helpers, and some of the files contain protected health information (PHI).

Dynamic workflows in Claude Code fit this job: they run many subagents from a script. His Claude Enterprise organization has applied the HIPAA configuration, the setting that brings Claude Code (local mode), meaning the terminal and the Code tab of Claude Desktop, under its Business Associate Agreement (BAA) with Anthropic. With that configuration applied, the BAA covers dynamic workflows, so members can process PHI with them. They are off by default, however. An Owner has to turn them on in **Organization settings > Claude Code** before the engineer can replace his stack of windows with a script.